`iss`, `aud` and `email` are the claims to inspect when verifying a Google Cloud setup of Workload Identity Federation (WIF) for the Claude API. `iss` should read `https://accounts.google.com`, `aud` should read `https://api.anthropic.com`, and `email` should equal the value in the Anthropic federation rule. Run this command from inside the workload to fetch its identity token from the metadata server and decode the payload:

```bash
curl -sS -H "Metadata-Flavor: Google" \
  "http://metadata.google.internal/computeMetadata/v1/instance/service-accounts/default/identity?audience=https://api.anthropic.com&format=full" \
 | jq -rR 'split(".")[1] | gsub("-";"+") | gsub("_";"/") | @base64d | fromjson'
```